**`/security-review` in Claude Code**

`/security-review` is a Claude Code command that runs an on-demand security pass over the changes on the current branch.

```
/security-review
```

A related tool, the Security guidance plugin, has a different scope and timing. With the plugin, Claude reviews and fixes vulnerabilities in its own code changes during the session, whereas the command examines the branch's changes when a user asks for it.